An older release and a setting that is switched off can each keep risk detection out of the console on a self-hosted Claude Managed Agents server. For the first, upgrade the server to a release that includes risk detection. For the second, open the settings file and look for `risk_detection.serve` set to `false`; take that entry out, and then apply the change. Docker Compose deployments have one more place to inspect. Any `.env` line that sets `CMA_RISK_DETECTION__SERVE` should be deleted, followed by the Docker Compose restart step.